# Briefing: what the choice of platform changes for Covered Models

A team comparing platforms for Claude Opus 5.6 or Claude Fable 5.2 should know that both are Covered Models. These models require 30-day data retention unless the organization qualifies to use them with zero data retention, and the requirement applies wherever they are offered.

**Custody of retained data varies.** Anthropic handles retained data on the Claude API, including Claude Platform on AWS. On Amazon Bedrock and on Google Cloud's Agent Platform, retained data stays within the cloud provider's environment, and each platform's own documentation gives the enablement steps. The two AWS entries therefore land on opposite sides: Claude Platform on AWS follows the Claude API, and Amazon Bedrock doesn't.

**Three ways exist to use a Covered Model.**

1. *With 30-day retention.* An organization that has a legacy zero data retention (Legacy ZDR) arrangement enables retention workspace by workspace.
2. *Under EFS ZDR.* Enterprise Frontier Safeguards, whose ZDR arrangement is in beta, can be set up by organizations that qualify. A workspace that uses EFS must not receive protected health information.
3. *Under Legacy ZDR.* The rule depends on the model being called.

**The exemption names its platforms.** An organization that already has Legacy ZDR can apply for a data retention exemption, which lets it use supported Covered Models under that arrangement for internal use. The application covers three platforms: the Claude API, Claude Platform on AWS, and Claude Models on Google Cloud (Anthropic managed). Amazon Bedrock and Claude Models on Google Cloud (Google managed), where the cloud provider is the data processor, aren't among them.